`if threaded and previous_id is not None` is the guard that decides whether hand-written Python code tries a continue request on a message thread (beta, the Claude Messages API's short-term conversation store). `threaded` says the conversation may still use a thread, and `previous_id` holds the last response id. When both hold, only the new messages go out. `system` and `tools` stay off the request, since sending either, even as `null`, returns a 400.

```python
if threaded and previous_id is not None:
    reply = client.beta.messages.create(
        model="claude-opus-5-6", max_tokens=16000, cache_control={"type": "ephemeral"},
        messages=new_messages,
        thread={"type": "continue", "previous_message_id": previous_id},
        betas=["message-threads-2026-08-12"],
    )
```